A controller at a small crypto fund notices at month end that the token amounts in her ledger no longer match what the wallets hold on-chain. She already works in Claude Code and wants to find and close those differences there.

The tres-recon-gaps skill handles this job. It belongs to the TRES Finance plugin, the official TRES Finance plugin for Claude Code, which covers blockchain accounting workflows, ledger management and transaction analysis and is published in the anthropics/claude-plugins-community repository on GitHub. The skill queries, displays and resolves reconciliation gaps, meaning mismatches between the ledger balance and the on-chain balance.

It has one stated requirement: `compatibility: "Requires TRES Finance MCP connector"`. The gap data comes from that connector, so she needs it in place before asking something like "show me the reconciliation gaps".